**Q: Our Zoom Meeting SDK integration is a mobile app, not a website. I assume it's fine to bundle the SDK secret inside the app, since the warning is really about browser code?**

No, the warning covers mobile too. The Zoom plugin for Claude, in Anthropic's knowledge-work-plugins repository, states it this way in its Meeting SDK environment-variables reference: "Never expose `ZOOM_SDK_SECRET` in frontend/mobile clients."

`ZOOM_SDK_SECRET` is the secret used to generate Meeting SDK signatures, and it comes from Zoom Marketplace -> Meeting SDK app -> App Credentials. The same reference says to generate the signature, `MEETING_SDK_JWT`, server-side and to keep it short-lived. Signing therefore belongs on your server, and the secret stays out of the mobile app just as it stays out of a web frontend.